# Code review: file rules in a Claude Code settings file

A pull request adds these permission rules to a project's `.claude/settings.json`:

```text
Write(docs/**)
NotebookEdit(notebooks/**)
MultiEdit(src/**)
Glob(data/**)
Write
```

**Overall comment.** The first four rules will have no effect. Claude Code evaluates file permissions using `Edit` and `Read` rules and nothing else, so a path attached to `Write`, `NotebookEdit`, `MultiEdit`, or `Glob` is never consulted. Since v2.1.210 it warns that such a rule "is not matched by file permission checks", but it leaves the rule in place and alters nothing else, which means the correction has to be made in this file.

**`Write(docs/**)`.** Change this to `Edit(docs/**)`. An `Edit` rule covers all file-editing tools.

**`NotebookEdit(notebooks/**)` and `MultiEdit(src/**)`.** Both take the same treatment and become `Edit` rules with their paths unchanged. `MultiEdit(path)` is a legacy form.

**`Glob(data/**)`.** The replacement here is `Read`, giving `Read(data/**)`. The exception is the `--allowedTools` flag, where Claude Code accepts a `Glob` rule without warning. This rule sits in a settings file, so the exception doesn't apply.

**`Write`.** No change is needed. A rule consisting of a tool name alone, such as `Write` or `Glob`, is matched at the tool level, and Claude Code doesn't warn about it.

Requested version:

```text
Edit(docs/**)
Edit(notebooks/**)
Edit(src/**)
Read(data/**)
Write
```